# Decision record: Files API references for a renovation-planning assistant

**Context.** A renovation firm's assistant runs on the Claude API. Quick questions go through the Messages API, and longer projects run as Claude Managed Agents sessions. Both rely on many site photos, currently passed as `url` sources, meaning links to images hosted online.

**Decision.** Upload each photo once with the Files API and reference it by its `file_id`.

**Reasons.**

*Links depend on an organization setting.* If an admin turns off **Allow images and PDFs by URL**, a Messages API request holding a URL-sourced image or PDF fails with `organization_media_urls_disabled`. A Managed Agents session carries on without such files, even ones sent before the change. Switching the setting back on does not bring a dropped file back; it has to be sent again in a new message. Neither `file_id` nor base64 sources are affected.

*Payloads stay small.* Size limits apply to each image (10 MB, base64-encoded, on the Claude API) and to the whole request (128 MB). References keep request bodies lighter than base64 would.

*Outdated photos can be removed.* Uploaded images generally cannot be deleted by the user, but those uploaded with the Files API can be deleted there. Anthropic does not train models on uploaded images.

**What stays the same.** Files must be JPEG, PNG, GIF, or WebP. A request may hold 600 images, or 100 on a model with a 200k-token context window, and going above 20 imposes a lower per-image dimension limit. Requests with many large images can still fail before reaching 600. Staff testing in claude.ai can attach 20 images per turn.

**Portability.** Amazon Bedrock and Claude Models on Google Cloud (Google managed) accept base64 sources only, so moving there would require base64.